**A sales campaign that publishes but optimizes badly**

A Meta campaign created through the QuickDesign CLI can publish successfully and still have its optimization crippled. The QuickDesign skill's Deploy Meta reference lists this among its gotchas: it happens when the objective is `OUTCOME_SALES` and no Meta pixel was supplied. The reference therefore tells Claude to recommend a pixel for that objective, found with `quickdesign meta pixels --account act_X` and passed to `quickdesign meta publish` as `--pixel`.